**Q: New to Claude plugins here. Am I right that I just describe the page I want in plain English to use the Frontend Design plugin?**

Yes, that is how Anthropic's Frontend Design plugin is used: you ask for an interface in natural language. The plugin's README in the `claude-plugins-official` repository gives three sample prompts:

```
"Create a dashboard for a music streaming app"
"Build a landing page for an AI security startup"
"Design a settings panel with dark mode"
```

Each one names a kind of interface (a dashboard, a landing page, a settings panel) and adds a little context, either the product it serves or a feature it needs. According to the README, Claude uses the plugin's skill automatically for frontend work like this.